While reviewing an automation for an online photo-cropping page, a freelance developer named Aiko notices that the mouse button gets pressed down on a crop handle but nothing ever lets go. She needs the step that ends the gesture.

That step is `left_mouse_up`, one of the browser tools in the Claude Messages API. Its input type is `BrowserLeftMouseUpInput`, and its job is to release the left mouse button at a viewport coordinate, which is a point in the browser viewport measured in pixels from the left and top edges. It is the counterpart of `left_mouse_down`, which presses and holds the button at a coordinate; pairing the two performs a custom drag. In Aiko's flow, the missing call is a tool use block with `name: "left_mouse_up"` and `toolset_name: "browser"`, releasing at the point where the crop edge should end up.